**Incident review: an agent loop that missed a refused summary**

*System.* The agent is written in Python and uses threshold compaction, a beta feature of the Claude Messages API that summarizes older context into a `compaction` block once input tokens reach a trigger. It runs on Claude Opus 5.6 and pauses after each summary.

*The code in production.*

```python
response = client.beta.messages.create(
    betas=["compact-2026-01-12"],
    model="claude-opus-5-6",
    max_tokens=16000,
    messages=messages,
    context_management={
        "edits": [{"type": "compact_20260112", "pause_after_compaction": True}]
    },
)

if response.stop_reason == "compaction":
    messages.append({"role": "assistant", "content": response.content})
    response = client.beta.messages.create(
        betas=["compact-2026-01-12"],
        model="claude-opus-5-6",
        max_tokens=16000,
        messages=messages,
        context_management={"edits": [{"type": "compact_20260112"}]},
    )
```

The two-call shape is correct. The first call pauses, the response is appended, and the second call, which omits the pause flag, produces the answer.

*What happened.* On one turn, safeguards blocked the summary. The API still paused, but the stop reason was `refusal` rather than `compaction`, so the `if` branch never ran and the second call was never made.

*Corrections.*

1. A pause is now detected by the presence of a `compaction` block in the response. An ordinary pause stops with `compaction` and holds only that block, while a blocked summary stops with `refusal`, and the block appears in both cases.
2. The block's `content` is now inspected. A value of `None` means there is no summary, either because the API wrote none or because safeguards blocked it, and the agent must keep its original messages when it continues.
3. On a refusal, the agent logs `stop_details`, which gives the policy category if there is one.

```python
block = next((b for b in response.content if b.type == "compaction"), None)
paused = block is not None
has_summary = paused and block.content is not None
if response.stop_reason == "refusal":
    print(response.stop_details)
```